**`docs/safety.md` and the merchant MCP server's README (anthropics/commerce-agents)**

`docs/safety.md` in the anthropics/commerce-agents repository documents what the merchant MCP server enforces. That server, `merchant-mcp-server`, is the reference implementation that stands between the hosted merchant agent on Managed Agents and a business's back-office systems. A second document covers production use: the server's own README has an identity section, which describes the change that a production deployment makes.